**Q: Where's the Reviewer in Claude Science chat?**

It's in the chat's activity panel. Once Claude has run code with Claude Science in that chat, open the activity panel and run the Reviewer from there, and Claude will check its work. The timing matters, because the Reviewer is meant for after code has run. Cowork differs: if your organization uses Claude Science in Cowork instead of chat, start a new Cowork task in the Claude desktop app, version 19.56994.0 or later, and select **Review** in the task's side panel after Claude has used Claude Science.